"Ship by June 12 and leave the public interface untouched" loses its force if a summary softens it to "ship soon with few changes." A boundary, preference, constraint, request, decision, agreement, or ruled-out choice has to survive stated exactly. Dates, names, numbers, exact wording, links, and references also have to be kept exactly, since they are hard to rebuild. These two demands are items (3) and (6) of six in the client-side compaction instruction, the prompt recommended when an application's code summarizes a Claude Fable 5.1 conversation on Claude Platform.